An eval is a test run on a developer's own cases that yields a number to decide from. For apps on Claude Platform, it answers something that spot checks cannot: how well a prompt works across all of the app's inputs. Reading a few of Claude's replies helps reveal specific faults, but it doesn't measure overall performance. Claude Academy offers an Introduction to evals course on the topic.